An equipment coordinator notices that every export from a cell counter carries the same header lines: machine name, serial number, maker, firmware. She wants to know where these unchanging details belong once the files are standardized.

The Field Classification Guide in the instrument-data-to-allotrope skill of Anthropic's bio-research plugin gives this rule for the Allotrope Simple Model (ASM): if a value describes the physical instrument and doesn't change between runs, it goes in `device-system-document`. The guide maps the fields as follows:

- instrument name to `model-number`, for example "Vi-CELL BLU"
- serial number to `equipment-serial-number`, for example "VCB-12345"
- manufacturer to `product-manufacturer`, for example "Beckman Coulter"
- firmware version to `firmware-version`, for example "v2.1.3"
- device ID to `device-identifier`, for example "Instrument_01"
- brand to `brand-name`

Her header lines pass both parts of the rule, so they all land in `device-system-document`.